# Decision Guide: A New Vendor Turns Up in a policy-monitor Sweep

The policy-monitor skill, from the privacy-legal plugin in the GitHub repository anthropics/claude-for-legal, reads saved reviews of data processing agreements (DPAs) during a sweep and compares them with the privacy policy. These questions follow how it treats a newly signed vendor.

**Is the policy silent on the vendor without conflicting?** If so, the gap is an ADVISABLE update. The skill applies that label when the processing is defensible with the policy as it stands but cleaner with an update. Its hypothetical case is a policy that says "we may share data with service providers" and a DPA signed with a new analytics vendor, which the policy neither names nor excludes.

**Does the company maintain a named subprocessor list?** If it does, the skill considers it advisable to add the vendor there. The advice depends on such a list being kept.

**How specific should new wording be?** The skill's quality standards ask for language specific enough to be meaningful but not so specific that routine changes break it. They note that "service providers who assist us in operating our business" ages better than naming every vendor.

**Whose voice should the draft use?** It should match the voice and style of the existing policy. For that reason Claude is told to read the actual policy document before drafting instead of relying only on the summary in the CLAUDE.md configuration file.

**What if the DPA review shows no gap?** The file still appears in the sweep report, under "No action needed". That section lists scanned outputs in which no gaps were found, confirming that they were reviewed.